Andre, a new hire, asks Claude Code to write a script into a shared tools folder and sees "Writes outside the working directories are blocked (permissions.blockWritesOutsideWorkingDirectories)". He searches all of his settings files and finds no such setting to remove.

`permissions.blockWritesOutsideWorkingDirectories` stops Claude from writing outside the session's working directories, and it doesn't have to come from one of Andre's own files. It can be supplied through `--settings`, or by a host application. There is also a third cause: Claude Code refuses these writes while it can't read `permissions` in his managed settings.

Since his own settings files don't hold the setting, Andre's next step is to ask whoever launches or manages the session. At his company, that is the platform team that set up his environment.